# Porting guide: from an Activity Feed pager to page tokens

A pagination loop written for the Claude Compliance API's Activity Feed cannot be pointed unchanged at groups or projects.

**What the existing loop does.** The Activity Feed, chat, and chat message endpoints take `after_id` and `before_id`. A correct loop copies `first_id` or `last_id` from the page it just received, never assembles a cursor from an object ID, and ends when `has_more` is `false`. An undecodable value draws a 400 `invalid_request_error`. The Activity Feed prints the value back (`Invalid activity_id format: 'activity_invalid123'`) if it is neither a cursor the API issued nor a well-formed activity ID; the chat endpoints say `Invalid pagination cursor for 'after_id'`, naming the parameter.

**Where it must change.** An opaque `page` token drives organizations, users, roles, role permissions, groups, group members, projects, project attachments, local and remote sessions, and session messages. A malformed token also yields a 400 `invalid_request_error`, worded per endpoint.

**The new loop.** Send each response's `next_page` back untouched. Stop on `has_more` being `false`, except on the session endpoints, which omit `has_more` and signal the end with a `null` `next_page`. In this Python sketch, `fetch` is your own function that sends the authenticated GET request and returns parsed JSON:

```python
def walk(fetch, path, params, session_endpoint):
    params = dict(params)
    while True:
        body = fetch(path, params)
        yield body
        if session_endpoint:
            if body["next_page"] is None:
                return
        elif not body["has_more"]:
            return
        params["page"] = body["next_page"]
```

Reading `body["has_more"]` on a session response would raise a `KeyError`, which is why the flag exists.